At the end of each semester, a coding bootcamp's operations lead goes through the organization's Anthropic members, pending invites, workspaces and API keys by hand. She wants a scheduled job to handle it, signed in through the school's identity provider.

The Admin API manages those resources, and Workload Identity Federation can mint a short-lived token for it from the provider's JWT. Two settings have to match:

1. The federation rule's `oauth_scope` is `org:admin`.
2. The service account that the rule targets has `organization_role=admin`.

The second setting is required because a service account's role determines which scopes a rule can grant, and a rule granting `org:admin` must target an `admin` account. Together they give full Admin API access apart from a few requests. One limit concerns federation rules themselves: an `org:admin` token can create or modify only rules scoped to `workspace:developer` or `workspace:inference`.